A customer-support routing service in Java has a generic override layer that wraps arbitrary configuration values as raw JSON and pushes them into Claude request fields. It works for some fields, yet an unusual override of the token limit ends in an `AnthropicInvalidDataException`.

The Anthropic Java SDK lets a builder method accept a `JsonValue`, its raw JSON type, to carry an undocumented or unsupported value, as in `.stopSequences(JsonValue.from("STOP"))`. On a Messages request there are three exceptions: `model`, `maxTokens` and a non-null `thinking` value. The SDK reads those before sending the request, so both `create()` and `createStreaming()` throw `AnthropicInvalidDataException`.

The override layer should exclude those three and set them the normal way, for instance `.maxTokens(1024L)` and `.model(Model.CLAUDE_OPUS_5_6)`. For a model that has no constant, the enum-like `Model` class offers `of()`.